**The plugin list is sorted newest first, so my poller stops reading once it hits a plugin older than its previous run. Is that safe?**

No, it can skip plugins. In the Plugins API, which is available only to Claude Enterprise organizations, a plugin might enter the `GET /v1/organizations/plugins` results with a `created_at` earlier than the time of your last listing. Stopping early misses that plugin, and filtering on `created_at[gt]` misses it for the same reason. Read the full list on every run and compare its `id` values with the ones you saved last time. In Python, with an Enterprise Admin API key that has `read:plugins`:

```python
import anthropic

client = anthropic.Anthropic()

previous_ids = set()  # fill with the IDs saved by the last run
current_ids = {plugin.id for plugin in client.organization.plugins.list(limit=20)}
new_ids = current_ids - previous_ids
```